Flat-pack furniture buyers chat with an assembly helper built on Claude Opus 5, tighten bolts for a quarter of an hour, then ask about the next step. The developer wants that first reply after the break to arrive as fast as replies in a steady exchange. The 1-hour prompt cache duration fits. In Anthropic's measurements on Claude Sonnet 5 and Claude Opus 5, the turn after a pause kept its warm-cache latency on the 1-hour setting, meaning it responded as quickly as a turn whose context is already cached. The latency result was reported for those two models only. For paused workloads on them, Anthropic's cost tests also point to the 1-hour duration over keep-alive requests that refresh the 5-minute cache, so the helper needs no background refresh timer.